A signed consent from a landlord was saved to the contract folder on Monday, yet Friday's weekly summary still lists that contract as pending. Chinedu, an in-house M&A counsel, wants to know why it was missed.

The summary came from the integration-management skill in Anthropic's corporate-legal plugin, which does not read contracts in real time during status reporting. When `/corporate-legal:integration-management --report` runs, the skill reads the tracker, `integration-tracker.yaml`, and not the contracts. A contract's status in the report is whatever the attorney has updated in the tracker, and nobody had recorded Monday's consent there.

To correct it, Chinedu runs `/corporate-legal:integration-management --update`, then either tells Claude that the consent was obtained or uploads a status document that covers it. A report generated after that update reflects the new status.